A general counsel is reading a review of a feature unlike anything his company has shipped before. He wonders what happens when a reviewing tool meets an issue it has no precedent for, and whether it would quietly assign a severity anyway.

Anthropic's claude-for-legal repository addresses this case in the launch-review skill of its product-legal plugin. The skill rates findings against a risk calibration table, the company's record of which patterns are usually FYI, usually require work or usually block. When a finding is novel, meaning it is not in that table, the skill tells Claude to say so explicitly, in these words: "This doesn't match any pattern in the calibration — needs a human call."

The decision therefore comes to him or his team. The skill also does not update the table itself; if the launch shows the calibration should change, a human edits the plugin's CLAUDE.md config.